# Worked example: adding a regulator with `/regulatory-legal:customize`

Suppose a lawyer uses the regulatory-legal plugin from Anthropic's claude-for-legal GitHub repository and wants to watch one more regulator. "Add a regulator" is among the phrases that the plugin's customize skill is meant to answer, alongside "update my watchlist", "edit my threshold", "change my [thing]" and "customize". The command accepts a section name or a plain description as its argument:

```
/regulatory-legal:customize add a regulator
```

The relevant part of the profile is "Regulators we watch". It lists the agencies, bodies, SROs and state regulators in scope, and it labels each one "leading", meaning most likely to drive policy impact, or "monitor".

The skill's instructions have Claude proceed in a fixed order. Claude displays the current value, asks for the new value, explains the downstream effects, gets confirmation and only then writes to the config. For this change, the skill supplies example wording for the explanation: "`/reg-feed-watcher` will sweep this regulator on its next run. `/policy-diff` will accept inputs from this regulator's rulemaking feed." The first of those skills sweeps regulator feeds and produces a digest, and the second matches new rules against the policy library.

One check can arise here. If the profile's jurisdiction footprint contains no jurisdiction that the new regulator covers, the profile would be internally inconsistent, and Claude is told to flag that tension. The same rule applies to a weekly digest paired with a materiality threshold that yields fewer than one item a quarter.

Claude handles one change at a time and is told not to re-ask the whole cold-start interview, the plugin's original setup conversation.